OpenTelemetry destinations in a Claude Console organization can't be modified with a Console Admin API key. Adding, changing, or deleting a destination is ruled out, and so is adding or removing a workspace on one. The limit persists when an admin has enabled **Allow API keys to perform sensitive actions**, because such a key has no user or service account attached. Calls like `DELETE /v1/organizations/telemetry_destinations/{destination_id}` should carry an access token with the `org:admin` scope.